Only the first half of removing files that Claude handed to a user has a deadline. The IDs must be gathered before the claude.ai chat is deleted, because the Compliance API for Claude Enterprise stops returning them afterward. They start with `claude_file_` and appear in Get chat messages under `generated_files` and under `files` on assistant messages, possibly without covering every file that remains. The removal itself can happen on either side of the chat delete. It uses Delete file, which ignores whether other chats or projects use the file and answers 404 when the file is already gone.